**When an external API failure crashes the agent**

An agent that crashes when an outside service times out, rate-limits a request or answers with a 500 may have a tool that let an exception escape. Uncaught exceptions are something the agent cannot work with, whereas a readable note like "search failed, try again" is usable input. The fix is to report the failure as ordinary output instead of raising it. In a Python `@tool` handler for the Claude Agent SDK, that message belongs in the result's `text` field.